Starting a new commerce agent on the reference packages in anthropics/commerce-agents begins with questions about the developer's stack. Once that interview is done, the plan is played back, and then a shopping agent, a merchant agent, or the two together are scaffolded. The Claude Code command that runs this sequence belongs to Anthropic's commerce-builder plugin and is typed as `/scaffold-commerce-agent`.